`max_characters`, when present in a text editor tool definition on the Claude API, states the length to which file contents are truncated when Claude views a large file. The setting is optional and is compatible only with tool version `text_editor_20250728` and later versions. Since the text editor tool runs in the developer's environment, the application that executes the `view` command (the one that reads a file) is the party that cuts the contents to that length.

```json
{
  "type": "text_editor_20250728",
  "name": "str_replace_based_edit_tool",
  "max_characters": 10000
}
```